# Code review: an agent definition ported from the Messages API

A developer moved a Messages API integration to Claude Managed Agents and submitted this body for `POST /v1/agents`, the call that creates a reusable agent configuration:

```json
{
  "name": "release-notes-writer",
  "model": "claude-opus-5-6",
  "inference_geo": "us"
}
```

**Comment 1: the geography pin is in the wrong place.** On the Messages API, `inference_geo` is a top-level request parameter, which is where this layout came from. Managed Agents never takes it at the top level. It belongs inside `model`, which must then be an object. The value itself is fine, as `"us"` and `"global"` are the two accepted choices for the geography that serves the agent's model requests.

```json
{
  "name": "release-notes-writer",
  "model": {"id": "claude-opus-5-6", "inference_geo": "us"}
}
```

**Comment 2: confirm model support before swapping IDs.** If the model ID later changes to one that does not support geographic inference pinning, keeping the pin produces a 400 error.

**Comment 3: the planned fast variant follows the same nesting.** The pull request description mentions a second agent in fast mode. That is set with `speed` in the `model` object, and only on a model that has fast mode, for example `{"id": "claude-opus-5-5", "speed": "fast"}`.

**Comment 4: the test compares request and response for equality.** That assertion is fragile, because create and update responses fill omitted `model` fields with defaults and express `effort` as an object like `{"type": "high"}`. Assert on individual fields instead.